Dr. Okafor's lab writes everything in Python, and a graduate student has been asked to let Claude query the lab's sample database over the web without switching languages.

FastMCP 3.x is the Python framework recommended by the `build-mcp-server` skill in Anthropic's mcp-server-dev plugin for remote MCP servers. It installs with `pip install fastmcp`. The skill's `server.py` looks like this:

```python
from fastmcp import FastMCP

mcp = FastMCP(
    name="my-service",
    instructions="Prefer search_items before calling get_item directly — IDs aren't guessable.",
)

@mcp.tool(annotations={"readOnlyHint": True})
def get_item(id: str) -> dict:
    """Fetch a single item by its ID."""
    return upstream_api.get(id)

if __name__ == "__main__":
    mcp.run(transport="http", host="0.0.0.0", port=3000)
```

`FastMCP(...)` creates the server with a name and tool-use instructions. The `@mcp.tool` decorator turns a function into a tool, and `readOnlyHint` marks it as read-only. The `mcp.run` call starts it over HTTP on host `0.0.0.0`, port 3000.